Telling one customer's requests from another's, and both from your company's own calls, is something Anthropic can do on the Claude API without you handing over identifying information about anyone. Say your app serves many customers who reach Claude through it, known as end customers. Each of them can be marked as a separate source of traffic while their identifying details stay with you. The feature that provides this separation is called user profiles.